**Q: Which key for pulling Claude Code session counts and lines of code per developer?**

Use a Console Admin API key, the kind that starts with `sk-ant-admin01-`. Those numbers come from the Claude Code Analytics API, which is part of the Admin API and serves organizations on the Claude Platform. An organization admin creates the key on the Admin keys page in the Claude Console (https://platform.claude.com/keys/admin-keys).

The API reports daily metrics for each user. You get sessions, code changes (lines of code, commits and pull requests), tool usage in the form of tool acceptance, and estimated cost by model.

A Console Admin API key cannot call the separate Claude Enterprise Analytics API. An organization that uses both the Claude Platform and Claude Enterprise can provision both keys and query each API for its own data.